An editor on a research desk wants every analyst to describe better-than-expected results the same way and is looking for a model paragraph. The earnings-analysis skill in Anthropic's earnings-reviewer plugin (financial-services repository) includes one in its workflow, built on sample figures that only illustrate the format. It opens with a bold headline naming the size of the beat and its driver:

```
■ **Revenue Beat by 3% Driven by Strong DTC Performance**
```

The paragraph below it quantifies the variance in dollars and percent against two benchmarks: sample revenue of $13.5B exceeded the analyst's own estimate of $13.1B by $400M (3%) and consensus of $13.2B by $300M (2%). It then compares the driver's growth with estimates, with Direct-to-Consumer (DTC) channels up 18% year over year versus a 12% estimate. Finally it cites management's explanation, in this example strong digital demand and successful product launches.